**Dividing the work: an example ownership plan for Managed Agents security**

Because the security settings of Claude Managed Agents (beta) sit on several different objects, a team can assign them by object. The following split is one example for an agent that runs in a cloud environment.

**Whoever defines the agent** handles three fields: `default_config.enabled` on the agent toolset, `permission_policy` on every tool, and `allowed_domains` on each web tool.

**Whoever manages environments and vaults** handles the two places where `limited` networking is recommended. The environment's `networking.type` should be `limited`, with just the hosts the agent needs. Each environment variable credential stored in a vault has a separate `networking` field, also `limited`, with just the hosts that particular key is meant for. The same person sets `injection_location` on the credential so that it goes into request headers only.

**Whoever writes the calling application** sets `budget`, the spending cap, on each session and deployment, and decides how the application authenticates to the Claude API. The first choice is a Workload Identity Federation rule enabled in a single workspace. Where that isn't possible, the application uses an API key whose scope is one workspace.

**An organization admin** sets up the IP allowlist, if the organization wants one. This optional control deserves consideration when two conditions hold: you use the first-party Claude API, and your organization's requests leave from fixed public IP addresses that you control. The admin needs a complete inventory first, since an overlooked address can be locked out.

Teams on Amazon Bedrock should confirm each setting, because some are unavailable there or have other defaults.